`/status`, run at the Claude Code prompt in a session that is in auto mode, includes an **Auto mode server** row. The row reads `Enabled` while the server's checks decide the session's actions, such as shell commands and network requests. It reads `Disabled` once the session has fallen back and the server's checks no longer decide them.